A Safety Case is something Anthropic sends to an organization for review, and it comes with a deadline of 7 calendar days. Within that window the team has to notice the case, investigate it, and respond. The Safety Cases API lets the organization's own tools take part in each stage over HTTP: they can find every new Safety Case, read the messages flagged in it, and send the team's response. This API is in beta and forms part of the Compliance API.